**Q: Race condition worry: the user hits cancel just after the agent finished, so my `user.interrupt` lands on an idle session. Any side effects in Claude Managed Agents (beta)?**

Normally none. Against a session that is already `idle`, an interrupt is a no-op.

One case behaves differently, and it applies to self-hosted environments. If the worker failed the work item that it had claimed (a memory-store mount error, for instance), the session sits `idle` with `stop_reason: requires_action` and no error event. A `user.interrupt` sent then re-queues the work for the next worker claim. If you run self-hosted workers, a late cancel against a session in that state puts the failed work back in line.